The Compliance API stays out of the parent hierarchy when Enterprise Frontier Safeguards (EFS) access turns it on. Suppose a Claude Console organization on Claude Platform on AWS gets access to the EFS beta and has a parent organization. The Compliance API starts recording activity for that organization, but it spreads neither to the parent nor to the other organizations under the parent. Eligible organizations linked to the same Verification Portal (portal.anthropic.com) profile are a separate matter: accepting the terms does turn it on for them.